Gathering the week's external meetings comes first, and checking that list with the user comes second. Research on each meeting follows only after that, and the last step pulls the findings together into the weekly brief. This four-step order is the process that Claude is told to follow in weekly-prep-brief, a skill in the partner-built Common Room plugin found in the anthropics/knowledge-work-plugins GitHub repository.